**An old conversation that can't see the new tool**

Since the morning, Lucía, a customer support supervisor, has been planning the week with the assistant in one long Slack thread. At lunch, her admin connected the support tool. She goes back to the same thread, asks for the newest open tickets, and gets a reply that begins "I can't reach…".

This is a known situation in Claude Tag, the way Claude works in Slack channels for Team and Enterprise organizations. Her thread started before the tool was connected, so Claude wasn't told about the new connector, which is the link that gives Claude access to that service.

The fix is to start a fresh thread. Lucía posts a new message in the channel, mentions `@Claude`, and asks for the newest open tickets there. A new thread is also where the check of any freshly connected tool should be run.